**The only barrier against another customer of your provider**

Token validity says little when an identity provider gives all its customers the same `issuer_url`, as Google and GitHub Actions do: a stranger's token is valid too. Upgrading self-hosted Claude Managed Agents from 0.17.0 or earlier brings a startup check, yet it catches only part of the unsafe configurations, so passing it isn't proof of safety. Bring the issuer entry in line with the rules for providers shared by other organizations, because what actually keeps outsiders out is your `roles` entries.